# Design note: showing authorship in a memory history viewer

This note covers an internal viewer for Managed Agents memory stores on Amazon Bedrock, built on the beta List Memory Versions endpoint. Each row displays one object of `type: "memory_version"`, a record of a single change to a memory.

**Columns.** Rows are keyed on `id` (`memver_...`) and grouped by `memory_id` (`mem_...`) within `memory_store_id` (`memstore_...`). The visible columns are `created_at`, `operation`, `path` and `created_by`. A detail panel holds `content`, `content_sha256`, `content_size_bytes`, `redacted_at` and `redacted_by`.

**Author labels.** The `created_by` value takes five forms, and the viewer labels each one:

| Actor | Meaning | Label drawn from |
|---|---|---|
| `session_actor` | An agent writing through a memory tool | `session_id` |
| `person_actor` | Someone signed in through an identity provider | `issuer`, `subject` |
| `role_actor` | An IAM role | `arn`, `role_id` |
| IAM user | An IAM user | A fixed "IAM user" label |
| `root_user_actor` | The root user of an AWS account | `arn` |

**Redacted rows.** Author and redactor are displayed separately. Redacting a version does not alter `created_by`, so the original writer stays visible. The redaction badge appears only when `redacted_at` is not `null`, and it names the caller in `redacted_by`. That caller can be a person, IAM role, IAM user or root user. The badge needs no session case, since no memory tool performs redaction.

**"Mine" toggle.** Turning it on adds `created_by_me=true`, which limits results to versions that the caller wrote through the API. The caller is whichever identity sends the request. With the toggle off, the viewer omits the parameter and gets its default of false.